EFS stands for Enterprise Frontier Safeguards, a Claude Platform feature that is in beta. It counts as zero data retention (ZDR), and it writes the workspace's Sealed Safety Data to storage owned by you, the customer. EFS differs from legacy zero data retention (Legacy ZDR) in how it treats keys. You can attach a customer-managed encryption key (CMEK) to an EFS workspace, while a Legacy ZDR workspace doesn't accept one.